A dog-walking marketplace creates a fresh profile whenever a Claude login brings an identifier that it hasn't seen, and some owners now have two profiles. Sign in with Claude, a Beta Service, calls for a check before that insert.

The identifier is `sub`, the ID token claim that stays the same for a person within one OAuth app. When `sub` is new, the app first looks for an account with the same email address, so that the user doesn't get a second one. The check needs the `email` scope, for example by requesting `openid email`.

If no account has the address, the app presents its privacy policy and its own terms, and only then creates the account. It stores the `sub` on that account and starts its own session. If an account does have the address, the `email_verified` claim decides how to link it.